A data analyst has spent weeks choosing which add-ons to turn on in her claude.ai account. She now wants to work from her terminal and wonders whether those choices will follow her there.

They do. Skills and plugins that a user has enabled on a claude.ai account now sync to Claude Code sessions in the terminal. Anthropic announced the feature in the claude.com changelog entry "Your claude.ai skills and plugins come with you to Claude Code," which lists CLI as its surface.

One condition applies: the Claude Code session has to be signed in with the same account on which the skills and plugins are enabled. The analyst therefore signs in to Claude Code in her terminal with her own claude.ai account, and the items she enabled there sync to that session.